**Keeping the programs on SSH hosts unchanged until a new installer ships**

An administrator may want the remote server and the Claude Code engine on SSH hosts to change only on the organization's own release schedule. In Claude Desktop on third-party (3P) installed from the offline installer, both programs take their version from the app, so holding the app's version holds theirs too. The setting for this is `disableAutoUpdates`. Once it is set, distributing a new installer is the only thing that changes those two programs on the hosts.